# The `model` object on a Claude Managed Agents agent

In Claude Managed Agents, an agent is a persisted, versioned configuration created through `/v1/agents`. Its `model` field may be a bare model ID string, but three settings become available only when `model` is written as an object: effort, speed and inference geography.

**Effort.** The agent's effort level sits next to the model ID:

```json
{"id": "claude-opus-5-6", "effort": "high"}
```

Two spellings are valid. One is a level string, chosen from `low`, `medium`, `high`, `xhigh` and `max`. The other is an object, such as `{"type": "high"}`.

**Speed.** Fast mode is switched on through `speed`, provided that the model has fast mode:

```json
{"id": "claude-opus-5-5", "speed": "fast"}
```

**Geography.** The `inference_geo` key pins which geography serves the agent's model requests. Its accepted values are `"us"` and `"global"`:

```json
{"id": "claude-opus-5-6", "inference_geo": "us"}
```

What the API returns after a create or update call is not a literal copy of what was sent. The response reports `effort` in object form, so an agent created with `"effort": "high"` comes back with `{"type": "high"}`. Any `model` fields that the request left out appear in the response with their default values. A program that reads the effort level from the response should therefore expect an object with a `type` key, whichever spelling the request used.